A browserless device polling Zoom for tokens has four possible outcomes to handle, according to the Zoom plugin's OAuth flows guide. It is finished when it receives `{ access_token, refresh_token }`. It must begin the whole flow again if the reply is `expired_token`. A longer wait between requests is called for by `slow_down`, and continued polling is the response to `authorization_pending`. These replies come from the token endpoint in Zoom's Device Authorization Flow.